**Healthy**, **Failing**, **No data** and **Disabled** are the four states in the **Delivery** column of the OpenTelemetry settings page in the Claude Console. Each row is a destination, an endpoint that receives spans from the Claude API. **Healthy** means the last delivery succeeded. **Failing** means it failed, and hovering reveals the error. **No data** appears when the API hasn't tried a delivery yet. **Disabled** marks a destination that receives no spans, with the reason shown on hover. The displayed state can lag by up to a minute.